Suppose you want Claude to build something that includes animations or interactive elements. With current Claude models, such as Claude 4.6 and later, say so outright: write into the prompt that the output should be animated or interactive. Developers migrating from earlier Claude generations should check their prompts for wanted features that go unmentioned. Requesting specific features explicitly is the migration step that covers this.